A product manager hears her engineers propose Model Context Protocol (MCP) and objects that the app already lets Claude call functions. To her the proposal sounds like a second name for something they have.

Treating MCP and tool use as the same thing is a common misconception. The two are complementary but different concepts. Tool use is about how Claude actually calls tools. MCP servers are about where the tools come from: they provide tool schemas and functions that are already defined. Her app can therefore have tool use while the team still writes every schema and function by hand. Adopting MCP means connecting the app to MCP servers that supply those schemas and functions, and tool use continues to describe how Claude calls them.